**Is there a worked example of Claude building finance documents through the API?**

*Asked by a developer at a small investment firm:* I want Claude to turn our numbers into spreadsheets, slides and PDFs from code. Has Anthropic published anything finance-specific that I can start from?

*Answer:* Yes. The Claude Cookbook has a notebook titled "Claude Skills for financial applications", written by Alex Notov and published on October 15, 2025. It uses three of Claude's Skills (Excel, PowerPoint and PDF) to build financial dashboards, portfolio analytics and automated reporting workflows. The code is Python and uses the Anthropic SDK, with the Skills requested through the beta Messages API. It assumes that you have already completed Notebook 1, "Introduction to Skills", so finish that setup first and confirm that you can create and download files.